# Code review: a status label for Claude Managed Agents deployments

The Python function below labels a deployment for an internal dashboard. Its argument is the parsed JSON of a Claude Managed Agents (beta) deployment object, the shape returned by `POST /v1/deployments`.

```python
def label(d):
    if d["status"] == "active":
        return "live"
    s = d["schedule"]
    if s and s.get("upcoming_runs_at"):
        return "will fire at " + s["upcoming_runs_at"][0]
    if s and s.get("last_run_at") is None:
        return "never ran"
    return "cannot run"
```

**1. Archived deployments are labeled live.** The computed `status` is only ever `"active"` or `"paused"`, and archived deployments report `"active"`. Test `archived_at` first.

**2. A paused deployment is shown as about to fire.** `upcoming_runs_at` stays populated during a pause, listing what the schedule would do if unpaused. It becomes empty only once `archived_at` is set. The array has up to 5 entries, and even on an active deployment a small per-schedule jitter means the run starts at or shortly after the listed time.

**3. "never ran" overstates the case.** `last_run_at` is the actual start time of the latest scheduled run. Manual runs do not update it, and it is null until a scheduled run completes, so a deployment that has been run manually can still show null. The value is kept after archiving, which makes it useful in the archived label.

**4. "cannot run" is wrong.** A pause suppresses autonomous triggers, while manual runs are still permitted.

```python
def label(d):
    s = d["schedule"] or {}
    if d["archived_at"] is not None:
        return f"archived (last scheduled start: {s.get('last_run_at')})"
    if d["status"] == "paused":
        return "paused: manual runs only"
    upcoming = s.get("upcoming_runs_at") or []
    if upcoming:
        return "next run at or shortly after " + upcoming[0]
    return "active"
```